**Removing an organization's webhook endpoint through the Claude API**

An organization that no longer wants one of its webhook endpoints can remove it with a single Claude API route. The request combines the HTTP method `DELETE` with the base path `/v1/organizations/webhooks` followed by the endpoint's ID:

```
DELETE /v1/organizations/webhooks/{webhook_endpoint_id}
```

Among the six operations of the beta organization Webhooks API, this one carries the name Delete Organization Webhook Endpoint.